A developer scripting a competitor-tracking pipeline needs to know what happens on the server when he registers a new brand, and what comes back for his script to read. He uses `quickdesign spy add` from the QuickDesign CLI (`@quickdesign/cli`), which adds a brand to the Spy Brands competitor ad library.

QuickDesign's backend, called the BFF, works through a fixed sequence. It resolves the input to a numeric Facebook page ID, then checks for duplicates by `facebook_page_id`. It gets the canonical page name from a 1-ad probe, picks a category and generates a kebab-case slug. The brand row is inserted with `idx=9999`, for the newest-first sort, and the initial ads are scraped. The response has this shape, plus an initial `ad_count`:

```
{ success, data: brandRow, suggestedCategory }
```

His script can take the new brand's row from `data` and the number of initial ads from `ad_count`.